A small firm builds a tool that helps penetration testers write up their findings. Its lead engineer wants to try Claude Mythos 5.2, has the model ID `claude-mythos-5-2` ready in a config file, and is looking for the step that lets the firm use it.

The step is an application. Anthropic makes Claude Mythos 5.2 available only to organizations verified through its verification programs, and an organization requests access by applying to the program that covers its use case. The Cyber Verification Program is one such program, described at https://support.claude.com/articles/14604842. The engineer should check whether that program covers the firm's work and apply to it if so. An organization with a different use case would apply to whichever program covers that work. Claude Mythos 5.2 is the same model as Claude Fable 5.2, with identical specifications and pricing.